**Q: My nightly sync script calls `memories.create()` for every file, whether it's new or changed. Will that keep my Managed Agents memory store current?**

It won't refresh the entries that are already there. In Claude Managed Agents memory stores (beta), create is not an upsert: `POST /v1/memory_stores/{memory_store_id}/memories` adds a memory at a `path` and does not overwrite an existing memory. Your script needs two branches. New files go through create, and changed files go through the update endpoint, `POST /v1/memory_stores/{memory_store_id}/memories/{memory_id}`, which identifies the memory by ID. The second branch looks like this in Python, where `mem` is the existing memory and `store` is its memory store:

```python
client.beta.memory_stores.memories.update(
    mem.id,
    memory_store_id=store.id,
    content="Run the linter before every commit.",
)
```